# Decision guide: which inference settings go with which provider

On a self-hosted Claude Managed Agents server, `inference.provider` (`CMA_INFERENCE__PROVIDER`) names the destination for model calls. Many other inference settings apply only to certain providers, so start from where the calls should go.

| Destination | Value | Settings to decide |
| --- | --- | --- |
| Anthropic | `anthropic` (default) | `inference.model_fallback` |
| Amazon Bedrock | `bedrock` | `inference.region`, `inference.api`, `inference.model_id_prefix`, `inference.list_models` |
| Google Cloud's Agent Platform | `vertex` | `inference.region`, `inference.project_id` |
| A Foundry resource | `foundry` | `inference.foundry.resource` or `inference.foundry.base_url` |
| Your own model gateway | `gateway` | The `inference.gateway` and `inference.credentials` settings |

**Does the provider expect a different ID for a model?** With `bedrock`, `vertex`, or `foundry`, use `inference.model_id_overrides`. It maps a model ID to the exact ID that the provider expects, and with `foundry` that ID is a deployment name. The map can be set only in the settings file.

**Do Bedrock model IDs need different leading text?** Change `inference.model_id_prefix`, the text placed before each model ID. It defaults to `us.anthropic.`, and to `anthropic.` when `inference.api` is `messages`.

**Should agents on Bedrock reach models newer than the server?** Leave `inference.list_models` at `true`. The server then reads Amazon Bedrock's lists of Claude models, which let agents use a model that came out after the server's release.

**Is the Foundry resource reached directly or at another address?** For direct access, put the resource's name in `inference.foundry.resource`, and calls go to `https://<resource>.services.ai.azure.com/anthropic`. For another address, such as a proxy, set `inference.foundry.base_url` to a URL that ends in `/anthropic`. Set one of the two, never both.